**Q: Config options and defaults for the riv2025-long-horizon-coding-agent-demo CDK stack?**

There are six, all passed with the `-c` flag on `cdk deploy`, according to the infrastructure README of the archived anthropics/riv2025-long-horizon-coding-agent-demo repository. `projectName` is the project name prefix and defaults to `claude-code`. `environment` takes dev, staging or prod and defaults to `dev`. `cpu` is measured in CPU units, where 1024 units equal 1 vCPU, and defaults to `2048`. `memory` is given in MB and defaults to `8192`. `useFargateSpot` switches to Spot instances and defaults to `false`. `logRetentionDays` sets CloudWatch log retention and defaults to `7`. Running `cdk deploy` with no flags therefore produces a dev deployment with 2 vCPU and 8 GB of memory, without Spot.